A food truck collective needs an assistant that fills a shared calendar with vending slots. The developer has read reference pages but cannot see how a lone function call grows into a program that keeps working through several steps.

Claude Platform's tutorial "Build a tool-using agent" follows that path. It builds a calendar-management agent in five concentric rings around an example tool named `create_calendar_event`. Each ring is a complete program that adds exactly one concept to the previous one. Ring 1 covers one tool call and one result. Later the developer writes the agentic loop by hand, meaning code that keeps running tools and returning their results to Claude, and finally swaps it for the tool runner SDK abstraction.

No ring depends on code from earlier rings, so the food truck developer can paste any one of them into a fresh file and run it.